**Q: If our admin revokes Claude Code Remote Control while people are connected, do all their sessions get killed?**

That depends on how each person started Remote Control, the feature that links claude.ai/code or the Claude mobile app to a local Claude Code session.

- **Started with `/remote-control`, `claude --remote-control`, or auto-connect at session start:** the session keeps running without Remote Control, and Claude Code archives it at claude.ai.
- **Started with `claude remote-control`:** this command runs a server, which stops, archives the sessions it was serving, and then exits.

Claude Code reports the disconnect as "Remote Control was turned off by your organization's policy". Anyone who wants to find one of the affected sessions again can open the archived sessions at claude.ai/code.